**Can I get a list of MCP tasks rather than looking them up one ID at a time?**

SEP-1686, created 2025-10-20 and recording the experimental tasks feature of the `2025-11-25` MCP specification, provides `tasks/list`. It is paginated, taking an optional `cursor` in `params`. The sample `result` contains a `tasks` array and a `nextCursor`:

```json
{
  "tasks": [
    {
      "taskId": "786512e2-9e0d-44bd-8f29-789f320fe840",
      "status": "working",
      "keepAlive": 30000,
      "pollFrequency": 5000
    },
    {
      "taskId": "abc123-def456-ghi789",
      "status": "completed",
      "keepAlive": 60000
    }
  ],
  "nextCursor": "next-page-cursor"
}
```

Both entries show `taskId`, `status` and `keepAlive`, while only the `working` task includes `pollFrequency`. Later protocol changes are not reflected in the proposal.